**Q: My understanding is that Juno lets Claude draft its screens but the founders still finish them by hand. Is that how it works?**

That's accurate. The front end of Juno, an AI health assistant for chronic illness, started in Claude Design. There the team wrote a `design.md` spec covering fonts, structure and colors, which Claude follows when generating new Juno screens. In practice the founders let Claude draft ten layouts, pick one, and refine it by hand. CEO Marshall Gould said they give Claude "some free rein to experiment with what would be good UX and UI," and "then, using our own taste, we make it better."